A documentation team builds a container image in which writers run Claude Code. Their lead, Amara, wants results to stay as files in the repository and never be published as web pages, even if someone edits a settings file.

The feature involved is Claude Code's Artifact tool, which publishes session output as a private web page on claude.ai. Setting the environment variable `CLAUDE_CODE_DISABLE_ARTIFACT` to `1` turns it off, and once the variable is set, no settings file can bring the tool back. That is the property Amara needs:

```bash
export CLAUDE_CODE_DISABLE_ARTIFACT=1
```

Someone who prefers a settings file can set `enableArtifact` to `false` instead:

```json
{
  "enableArtifact": false
}
```

The `disableArtifact` key also turns the tool off, but it is deprecated.